**Why do people keep suggesting software testing and background research as uses for Claude's computer use tool?**

Latency is the reason. When Claude operates a desktop through the computer use tool, the interaction might be too slow compared with a person performing the same computer actions directly. Anthropic therefore advises focusing on use cases where speed isn't critical, and automated software testing and background information gathering are its two examples. The advice has a second condition that is easy to miss: run those jobs in trusted environments. To judge your own idea, ask whether it still works if Claude takes longer than a human would, and whether you trust the environment it will run in.